**Memo to module authors: dividing ownership of Anthropic Terraform types**

Our repository will hold three directories for the beta `anthropics/anthropic` provider. Please place new resources as follows.

| Directory | Types |
| --- | --- |
| Organization | `anthropic_workspace`, `anthropic_workspace_member`, `anthropic_service_account`, `anthropic_workspace_service_account`, `anthropic_federation_issuer`, `anthropic_federation_rule`, `anthropic_federation_rule_workspace`, `anthropic_external_key` |
| Managed Agents | `anthropic_beta_agent`, `anthropic_beta_environment`, `anthropic_beta_vault`, `anthropic_beta_vault_credential`, `anthropic_beta_memory_store`, `anthropic_beta_memory`, `anthropic_beta_deployment`, `anthropic_skill` |
| Managed Agents on Amazon Bedrock | `anthropic_beta_bedrock_agent`, `anthropic_beta_bedrock_memory_store`, `anthropic_beta_bedrock_memory` |

The table is not the full catalog. For other types and for data sources, consult the Terraform Registry.

Watch the spelling in the middle row. Seven of the eight names contain `beta`, and the skill type does not: it is `anthropic_skill`.

The Bedrock row covers agents, memory stores and memories. Code that sets `platform = "bedrock"` uses only Amazon Bedrock types, so an agent there is an `anthropic_beta_bedrock_agent`.

The organization directory covers workspaces, service accounts, federation and external keys, and it has one duty toward the Managed Agents directory. When it creates a workspace, it can also create a Workload Identity Federation rule for that workspace, and the Managed Agents configuration then uses the rule as its credential. Whoever adds such a rule must, in the same configuration, add the rule's service account to the workspace through `anthropic_workspace_service_account`. Reviewers of the organization directory should look for both resources in any change that introduces a rule for this purpose.